Once a control's check result or current value differs from the one its attestation was saved on, that Security posture attestation ends without anyone acting. The Compliance API Activity Feed reports this, possibly late, and the control named in the activity should then be reviewed. Do not read the event as the `review_date` end date expiring. In a security information and event management (SIEM) system, the activity to match carries the action `lapsed`:

```sql
type == "org_security_control_attestation_updated"
AND action == "lapsed"
```